The founder of a code-review product opens the Verification Portal, ready to agree to the terms so that client engineering teams can get Anthropic's safeguards. He notices that the program's card says nothing about customers.

He should hold off on accepting. For a company that plans to offer Enterprise Frontier Safeguards (EFS) on Claude Platform, the **Enterprise Frontier Safeguards** card under **Programs** should mention its customers. When it doesn't, the company chooses **Customer use** when the portal asks, and does so before accepting the terms. The choice deserves care, since the company can't switch back from **Customer use** on its own.

If the portal never presents **Customer use** as an option, the founder stops there and asks his Anthropic account team.